`pending.result()` after the loop closes out a Python background compaction program (beta, Claude API). If the compaction request, tracked by the `Future` named `pending`, has not been handled when the last turn ends, this call waits for it. `swap_in` then replaces the first `sent` messages with the summary, before the conversation is saved or continued, so a summary on its way is not lost. Anthropic's example finishes by shutting down the thread pool.

```python
if pending is not None:
    swap_in(history, pending.result(), sent)
executor.shutdown()
```